A session whose child process never initializes doesn't occupy a slot on a Claude Code self-hosted runner forever. By default the runner waits 15 minutes after cloning and then frees the slot. If a turn has already begun before initialization, the session survives until the child's activity channel has carried no line for that same number of minutes. The setting behind this wait is `--startup-timeout-min`, which takes minutes and turns off at `0`. It applies to self-hosted environments, a public beta for Team and Enterprise plans in which cloud sessions run on your hosts.

```bash
# Turn the startup timeout off
claude self-hosted-runner --startup-timeout-min 0
```